**Q: A vendor asked us to link our Claude organization so that we pay for their app's usage ourselves. Once we link, are we stuck with whatever they spend?**

You keep control. The arrangement is called Linked billing, launched in beta on November 17, 2026, and it let customers pay for the Claude usage in a developer's app through their own Claude organization. The paying customer had two controls in the Claude Console:

- **A spend cap:** set a limit on what that app can spend.
- **Unlinking:** remove the link between the app and your organization.

Both actions are on your side, in the Claude Console. Linked billing worked for customers whose organization pays Anthropic directly for API usage, so confirm that yours does first.